**Email handoff in the canva-creator skill**

The canva-creator skill, part of Anthropic's small-business plugin, does not stage emails directly. Claude drafts the email content, and the owner copies it into their own email tool when they are ready to send. The Stage 4 handoff message in the skill's boutique worked example gives the reason: "We don't stage emails directly; that lets you preview the formatting in your sending platform first."